**`workflow_run.created` and workflow runs (Claude Managed Agents, beta)**

`workflow_run.created` announces a new workflow run in Claude Managed Agents. A workflow run is background work started by the session's agent, and it executes a plan, which is a program that the agent wrote. The event is emitted exactly once for each run and comes before the run's other `workflow_run.*` events. Its `workflow_run_id` identifies the run, and the same value appears on every `workflow_run.*` event belonging to that run.